A self-hosted sandbox worker on Claude Models on Google Cloud (Anthropic managed) polls an environment for work, then acknowledges, updates, sends heartbeats for and stops work items. Polling uses `GET /v1/environments/{environment_id}/work/poll`. Updates go to `POST /v1/environments/{environment_id}/work/{work_id}`, and the other actions append `/ack`, `/heartbeat` or `/stop` to that path. Holding `environments.update` does not cover these routes, because Google Cloud IAM checks a distinct permission for them, `environments.processWork`.